Checking model support before enabling async tools avoids a refusal from the API, which rejects the setting whenever any model available to the agent lacks support for them. In the Anthropic Terraform provider, the answer for each model is `capabilities.async_tools.supported`, found on every item of the `anthropic_models` data source. The setting subject to this check on `anthropic_beta_deployment` is:

```hcl
async_tools = { enabled = {} }
```